**Add key (Claude Console, EFS customer key)**

**Add key**, found under **Encryption keys** on the Claude Console's Data retention page (`https://platform.claude.com/data-controls/retention`), is where an Organization Admin adds a customer's encryption key for Enterprise Frontier Safeguards (EFS) on Claude Platform. In the dialog box, select **Use this key exclusively for one of your customers**. The checkbox may not appear. In that case, close the dialog box and use the Admin API to add the key.